`/customer-research` is the command for the research skill in Anthropic's customer-support plugin, and it takes a question or topic as its argument:

```
/customer-research <question or topic>
```

The skill's description names four occasions for using it: a customer asks something that has to be looked up, someone is investigating whether a bug has been reported before, someone wants to check what a specific account was previously told, or background is needed before drafting a response.